# Removing file copies that Claude fetched to the cloud

After a Claude task has pulled copies of files from your connected folders into the cloud, you may want those copies gone. For subscribers on Pro, Max, and Ultra plans, the fetched copies are tied to the session in which Claude retrieved them, and they're removed along with it, in line with Anthropic's data retention practices. The action to take is deleting the Cowork session.